**If my request still contains all 200 definitions, doesn't Claude read all 200 at the start anyway?**

No. What you send and what enters the context window are separate things when the Claude API's tool search tool is enabled. At the start, Claude's context holds only the tool search tool and any tools you left non-deferred, meaning those without `defer_loading: true`. Suppose 197 of your 200 tools are deferred. Claude then begins with the other three plus the search tool. When it needs something beyond that set, it searches the catalog with the tool search tool, and the matching definitions are loaded at that point. This works on Claude 4.5 and later models.